You lowered effort hoping for tighter replies, and the answers shown to your users are still lengthy. That outcome matches how Claude Opus 5 behaves: its user-facing responses can be long by default, and a reduced effort setting does not shorten them with any reliability. Address length in the prompt itself by telling the model plainly to be concise. Although Claude's latest models generally lean toward brevity, Claude Opus 5 is one that differs.